**Identity token option names by SDK language**

`identity_token_provider` (Python) and its counterparts hand an identity token, such as a Microsoft Entra token, to the Anthropic SDK. With it set, the SDK performs the `POST /v1/oauth/token` exchange and runs the refresh loop. Where the option takes a token provider, that provider is called again on every refresh.

| Language | Option |
|---|---|
| Python | `identity_token_provider` |
| TypeScript | `identityTokenProvider` |
| PHP | `identityProvider` |
| C# | `IdentityTokenProvider` |
| Go | `option.WithFederationTokenProvider()` |
| Java | `IdentityTokenConfig` |
| Rust | `.identity_token()` |